A data-pipeline team runs its Claude Managed Agents (beta) sandboxes on its own infrastructure. An engineer wants the agent's command-line tools to authenticate to outside services without the agent ever seeing the real keys.

The vault credential type built for that goal is `environment_variable`: the sandbox holds an opaque placeholder, and the real secret replaces it at egress, when a request leaves the sandbox. However, `environment_variable` credentials are not yet supported with self-hosted sandboxes, so this team can't use them directly.

The same behavior is still reachable. The team can run its own proxy that replaces placeholder values with the real secrets at egress. The tools in the self-hosted sandbox then work with placeholders, while the substitution happens in the proxy that the team operates.